# Worked example: estimating a monthly bill on Claude Fable 5.2 or Claude Mythos 5.2

Suppose a Messages API workload uses 100 million uncached input tokens, 20 million output tokens and 500 million prompt cache read tokens each month. Cache writes are left out of this estimate, and token counts are held fixed.

| Line | Claude Fable 5 | Claude Fable 5.2 |
|---|---|---|
| Input | 100 × $10 = $1,000 | 100 × $8 = $800 |
| Output | 20 × $50 = $1,000 | 20 × $40 = $800 |
| Cache reads | 500 × $1 = $500 | 500 × $0.20 = $100 |
| Total (USD) | $2,500 | $1,700 |

Half of the $800 saving comes from cache reads, whose price per million tokens is $0.20 on Claude Fable 5.2 against $1 on Claude Fable 5.

The Mythos pair gives identical totals. Claude Mythos 5.2 charges $8, $40 and $0.20 USD per million input, output and cache read tokens, where Claude Mythos 5 charges $10, $50 and $1. That model is Claude Fable 5.2's counterpart for organizations verified through an Anthropic verification program such as the Cyber Verification Program, so verify access before switching IDs.

Fixed token counts are an assumption to test. After moving to Claude Fable 5.2, rerun your effort sweep (a comparison across effort levels, which set thinking depth) on your own evals, and measure cost and latency afresh. Inherited system prompts, skills and other instructions need a check for content designed for earlier models.

One item falls outside the table. Priority Tier supports Claude Fable 5 but not Claude Fable 5.2, so a Priority Tier commitment calls for separate capacity planning.